A hint like "Look for the word 'heat' — that means energy transfer" is a keyword strategy, one of six mistakes Claude is told to avoid when supporting below-level science students. The other five are support stations that reveal answers, a simplified phenomenon, an explanation given away before the investigation, a reading or video assigned while classmates investigate, and literacy-only help standing in for scaffolding of science practice. This list of failure modes belongs to rule R4 in the science reference of Anthropic's `k12-lesson-differentiation` skill.